One Claude API response may hold several tool use blocks, and the application has to decide how to send the outputs back. The traditional tool calling loop in the Claude Cookbook sends them together instead of one message per tool. Its Python code runs all the requested tools, collects each `tool_result` block, and adds them at once under the `user` role before the next API request:

```python
messages.append({"role": "user", "content": tool_results})
```

The content of that single message is the list named `tool_results`.